The values `2026-10-21` and `experimental-claude-tag-2026-10-21` appear in the example request for listing a Claude Tag Bundle's allowed and blocked hosts. The first is a string sent in the `anthropic-version` header. The second is sent in `anthropic-beta`, whose type is an array of AnthropicBeta values. Both headers are marked optional on List Bundle Domains, the beta Claude API endpoint that returns this list.